# The Four Supported Connectors of Claude for Manufacturing, Compared

Anthropic's Claude for Manufacturing plugin works with four systems once they are connected. The known-systems registry of its `custom-connector` skill, in `known-systems.md`, rates all four "1 — supported" on the skill's access ladder of numbered tiers, but they differ in how they are reached and in what can be written.

| System | How it is reached | What the registry notes |
|---|---|---|
| Oracle NetSuite | Vendor-native MCP server | It is read-write. Accounts are heavily customized, so custom fields should be expected. |
| Infor M3 | The company's own M3 MCP server, one per M3 tenant | The plugin only reads, although the server exposes writes. |
| Microsoft 365 | Anthropic connector | It is read-only by default. Write is an admin opt-in, and Teams has no write path. |
| Autodesk Fusion | First-party integration | It works with the desktop app only. |

The three business systems handle writes in three ways. NetSuite's MCP (Model Context Protocol) server reads and writes. Microsoft 365 writes only after an admin opts in, and even then not to Teams. Infor M3 stays read-only because of the plugin, not because the server lacks write operations.

Infor M3 also has an error rule of its own: when an M3 tool call returns an error, the registry tells Claude to inform the user and fall back to a file export. The M3 connector does not extend to Infor CloudSuite/LN, which is a separate Tier 3 entry reached by REST APIs through Infor ION.

Autodesk Fusion is the only one of the four declared in the plugin's `.mcp.json`. Any system in the registry beyond these four is handled as a `custom-connector` engagement.